**Where to learn whether an SSO connection was OktaSAML or GenericOIDC**

The kind of single sign-on (SSO) connection, such as "OktaSAML" or "GenericOIDC", is reported by the Claude Compliance API on the activation record and not on the deactivation or deletion records. It sits in the `connection_type` field of `org_sso_connection_activated`. The `org_sso_connection_deactivated` and `org_sso_connection_deleted` activities lack that field. What all three share in `GET /v1/compliance/activities` responses is an identifier for the connection, which may be absent or null, named `connection_id`.